The harness adapter in `/claude-api build-eval`, the workflow for building evals of Claude-powered applications, is a thin layer added to an existing harness. A harness is the script that runs the app over eval inputs. The adapter emits `results.jsonl` and a `traces/` directory in the shape set by the report's schema. That output shape is the only contract the eval report needs, so the workflow's own scaffold does not replace a harness that already exists.